**I opened the Transcript for a flagged message and found nothing but an ID. No prompt, no reply. Is the file broken?**

Probably not. In Enterprise Frontier Safeguards (beta), a flagged message that came from Claude Managed Agents gets a Transcript with the session's ID where the prompt and response would normally be. The session itself is what you inspect:

1. Take the session ID from the Transcript file, or read the message through the Safety Cases API (beta, select platforms).
2. List that session's events, using a Developer API key that can view sessions in the workspace the Safety Case belongs to.
3. If the session has threads, list the events of each thread too.

Those events may not contain the flagged content, so go through the entire session.